Every conversation in Anthropic's example insurance chatbot, written in Python with Streamlit, opens with two messages that the customer never wrote. One carries the task instructions in the user role, and the other is a one-word acknowledgment in the assistant role. The app creates them once, guarded by a check for an existing history, and stores them in `st.session_state.messages`:

```python
if "messages" not in st.session_state:
    st.session_state.messages = [
        {"role": "user", "content": TASK_SPECIFIC_INSTRUCTIONS},
        {"role": "assistant", "content": "Understood"},
    ]
```

Afterward, `chatbot = ChatBot(st.session_state)` hands that state to the class that calls Claude through the Anthropic SDK.